Claude Managed Agents puts two line items on a bill: the tokens a session consumes and the session's runtime. Anthropic lists token charges at its standard model rates and runtime at $0.08 USD per session-hour, counted only while the session's status is `running`. Amazon Bedrock is an exception to these figures. AWS bills Claude Managed Agents usage on Bedrock, so the Managed Agents rates that Anthropic publishes on its pricing page don't apply to that platform.